**Adapting the Python cost request to your own tag key**

A consultancy on Claude Enterprise labels its claude.ai projects with a project tag named Client matter, whose key is `client_matter`. It wants November's cost per project and per matter from the Usage and Cost Analytics API, where reports by project and project tag are in beta. With the latest Python SDK installed, the script looks like this:

```python
import anthropic

client = anthropic.Anthropic()

rows = client.beta.organization.analytics.cost.list(
    starting_at="2026-11-01T00:00:00Z",
    ending_at="2026-12-01T00:00:00Z",
    group_by=["claude_project_id", "tags.claude_project[client_matter]"],
    limit=1000,
)

for row in rows:
    tags = row.group.tags or {}
    matter = tags.get("claude_project", {}).get("client_matter")
    print(f"{row.group.claude_project_id}, {matter}: {row.cost.amount}")
```

**What changes.** The tag key appears twice: inside the brackets of the `group_by` value and in the second `.get()` call. An organization whose key is `cost_code` writes `tags.claude_project[cost_code]` and `.get("cost_code")`. The two timestamps select November, and a different month needs both of them edited.

**What stays.** The word `claude_project` is fixed, in `group_by` and in the lookup alike. The line `tags = row.group.tags or {}` also stays, so that the lookup returns `None` for a row without tags. The project ID comes from `row.group.claude_project_id` and the cost from `row.cost.amount`.

**What is optional.** Either `group_by` value works alone. Keeping only `claude_project_id` gives a total per project, and keeping only the tag value gives a total per matter.

**Which credential.** `anthropic.Anthropic()` picks up the key from `ANTHROPIC_API_KEY`. It has to be an Analytics API key that has the `read:analytics` scope. The organization's primary owner turns on the Analytics API and creates that key. A key belonging to a parent organization can't report by project tag.